Each entry in `items` of the `anthropic_federation_rules` data source (Anthropic Terraform provider) has fields that identify the rule and its issuer. `id` is the tagged ID of the federation rule, `name` is a slug identifier chosen by an admin, and `description` is optional free text. `issuer_id` gives the tagged ID of the issuer whose tokens the rule accepts, while `issuer_name` gives that issuer's display name as it stood at read time.